The command channel of the Zoom Video SDK, used to send and receive commands, is session-scoped, according to the video-sdk/linux skill in the partner-built Zoom plugin from the `anthropics/knowledge-work-plugins` repository. It does not span different sessions. As a result, the sender and the receiver must both be in the same session. The skill covers the feature in `examples/command-channel.md`.